**Test plan: a tutoring screen that streams Claude's thinking summary**

*Feature under test.* A math tutoring app calls Claude Opus 5.5 through the Claude API with thinking, which lets Claude reason before it answers. The app follows the streaming thinking summaries pattern: a summary of the reasoning appears while it arrives, and the answer comes after it.

*Case 1, order.* Stream a response. The summary panel fills progressively, and the answer is shown afterward.

*Case 2, block types.* A response can contain thinking blocks and also redacted thinking blocks. Both kinds can stream, so confirm that the handler copes with either one.

*Case 3, block features.* The blocks that carry thinking have summaries and signatures. The screen uses the summary. Review how the storage layer treats both features.

*Case 4, follow-up turn.* An application can send thinking and redacted thinking blocks back to the API. Ask a second question and inspect what the request returns to Claude.

*Case 5, token logging.* During streaming, `output_tokens_details` arrives only in the final `message_delta` event. The logger must read it there and not earlier. This Python helper takes the final usage object as a dictionary:

```python
def thinking_share(usage):
    thinking = usage["output_tokens_details"]["thinking_tokens"]
    return thinking / usage["output_tokens"]

usage = {
    "input_tokens": 64,
    "output_tokens": 505,
    "output_tokens_details": {"thinking_tokens": 163},
}
assert 0.32 < thinking_share(usage) < 0.33
```

*Not a bug.* `output_tokens` won't match the text on screen, since it includes the full thinking and the panel holds only a summary. Writing that summary has no charge.